Two developers are comparing notes at a meetup. One freelances alone and has almost no team software set up. The other works at a company with a long-established set of tools that nobody wants to replace. Both wonder whether a Claude add-on for standups, reviews and design write-ups would suit a setup like theirs.

Engineering, a plugin in the Claude plugin marketplace, addresses both cases in one sentence of its listing: "Works with your existing tools or standalone." By that description, the company developer can use the plugin alongside what the team already runs, and the freelancer can use it standalone. The listing names the plugin's scope as standups, code review, architecture decisions, incident response and technical documentation. Each of them can start from the "Add to Claude" link at claude.com/marketplace/plugins/engineering.